`filename` and `title` stopped carrying values in the Claude Compliance API Activity Feed on September 24, 2026. On file, project document, and artifact activities, both fields became always empty or omitted. The removal was retroactive, so activities recorded before that date lost their names and titles too. The ID on each activity remained the way to reach the missing text: a caller looked up the file name, project document name, or artifact title by that ID, using a Compliance Access Key with the `read:compliance_user_data` scope.